Always-on describes a self-hosted Claude Managed Agents (beta) worker that runs as a long-lived process and keeps polling the work queue. All of its network traffic consists of outbound HTTPS requests. Because the worker reaches out for work instead of waiting to be called, you have no endpoint to expose to Anthropic. The alternative way of claiming work, webhook-triggered, does need such an endpoint.